**Code review: a C# request ported from an older model to Claude Opus 5.6**

The change under review uses the Anthropic C# SDK and updates only the model ID:

```csharp
AnthropicClient client = new() { ApiKey = null };

var response = await client.Messages.Create(new MessageCreateParams
{
    Model = "claude-opus-5-6",
    MaxTokens = 16000,
    Thinking = new ThinkingConfigEnabled { BudgetTokens = 2048 },
    Messages = [new UserMessageParam { Content = "Solve: 27 * 453" }],
});
```

**Comment 1, on the client.** The author says `ApiKey = null` is meant to fall back to an `ant auth login` profile. It has the opposite effect, because any assignment to `ApiKey`, null included, stops the client from reading that profile. Write `new()` with no initializer. Reserve `ApiKey` for a deployment that must inject one specific key, and even then never hardcode it; use a form such as `Environment.GetEnvironmentVariable("MY_API_KEY") ?? throw new Exception("MY_API_KEY is not set")`.

**Comment 2, on the budget.** This line was valid for the pre-4.6 model it was written for: 2048 meets the 1024 minimum and is smaller than `MaxTokens`. On Claude Opus 5.6 it returns a 400. Fixed budgets are gone from Opus 4.7+, Sonnet 5+ and Fable / Mythos 5/5.1/5.2, and they are deprecated on Opus 4.6 and Sonnet 4.6.

**Comment 3, on the replacement.** Use adaptive thinking, in which Claude chooses when to think and for how long. It is the recommended mode for Opus 4.6+, Sonnet 4.6+ and Fable / Mythos 5/5.1/5.2.

```csharp
Thinking = new ThinkingConfigAdaptive { Display = Display.Summarized },
```

The assignment compiles as written. `Thinking` has type `ThinkingConfigParam?`, and variant classes such as `ThinkingConfigAdaptive` convert to it implicitly, with no wrapper object.